**A test that expected an error and got an empty list**

A telecom company's CI suite includes a check that sends a deliberately misspelled model name to Claude's spend reporting and asserts that the call fails. After the team migrated, the check went red: the request succeeded and returned no rows.

Both behaviors are correct for their endpoints. On the legacy Claude Enterprise usage and cost reports, an unrecognized name in the `models[]` filter returns a 400 error. In the beta Usage and Cost Analytics API (`/analytics/usage` and `/analytics/cost`), an unrecognized name simply matches nothing.

A typo in a configuration file therefore looks the same as a model with no usage, and error handling built around the 400 never fires. The team can change the test to expect no rows. To see which model names have data in a range, it can request `group_by[]=model` without the `models[]` filter and compare its configured names with the results.